**Calibrating drill difficulty without a school name**

To set the difficulty of its drills and exam forecasts, Anthropic's claude-for-legal law-student plugin uses one piece of information about where a student is enrolled: the school type, given as T1, T2, T3 or T4. The name of the institution is not required. This question appears in Part 1 ("Where you are") of the plugin's setup interview, run as `/law-student:cold-start-interview`.